A parking-garage software vendor is wiring a terminal script that asks an agent to look over its login code and prints the reply. The first draft passes the request as a bare string and starts listening afterwards.

Both habits need changing for Claude Managed Agents. A `user.message` event carries its text inside `content`, a list of content blocks, each a dict with `"type": "text"` and the `text` itself. Order matters too: a session's event stream delivers only events that occur after it opens, so anything emitted earlier is missed by a late listener. The Python SDK pattern opens the stream first and sends from inside it:

```python
with client.beta.sessions.events.stream(session_id=session.id) as stream:
    client.beta.sessions.events.send(
        session_id=session.id,
        events=[{
            "type": "user.message",
            "content": [{"type": "text", "text": "Review the auth module"}],
        }],
    )
    for event in stream:
        ...  # process events
```